Postman set out to address manual API work by building an AI-native experience rather than bolting AI onto individual tasks. According to Anthropic's case study, Postman wanted that experience to have full context of a developer's workflow and to act across the entire platform. The case study places this effort at a time when AI agents are becoming primary consumers of APIs alongside human developers.